When an auditor matches Bundle targets from the Claude Tag API to Slack channels, access granted by channel name can go unnoticed. A Bundle is a named set of access such as connectors and repositories, and its targets list is restricted to channel and workspace attachments. Attaching by name is done with a rule that covers many channels, and claude.ai is the place to look for it. The API is a beta that only Claude Enterprise organizations can use.